If outsiders use something that a company built on Claude, Anthropic wants to know that, along with whether those users can prompt the model, plus a product link and brief description. It also wants identifiers for places where the company uses Claude: Azure subscription IDs, AWS account IDs, project numbers for Google Cloud projects, and IDs of other Claude organizations. Product teams and cloud admins hold these answers, which go into the Verification Portal form reached from a vendor's link when applying for zero data retention or the beta Enterprise Frontier Safeguards.